**What a bigger Claude plan changes on Claude Platform, and what it leaves alone**

A developer who wants more from the API credits bundled with Claude Max, Ultra, or Team can test each goal against the rules below. The credits go to a linked Claude Console organization and are unavailable on cloud platforms.

**Goal: more credits this week.** Going from Max to Ultra delivers prorated API credits at once, followed by $200 USD each billing cycle. Google Play subscribers should plan for a delay, because their $200 USD credit arrives later, at the next renewal or before it. Adding Team seats is slower: they first count in the following billing month's credit.

**Goal: a larger Team pool.** Four Premium seats ($100 USD each) and four Standard seats ($20 USD each) yield $480 USD. A fifth Premium seat lifts that to $500 USD and no further, since the pool is capped there. Removed seats stay on the plan until it renews, and the credit might fall after that.

**Goal: a higher usage tier.** Linking an eligible plan guarantees at least Start. Monthly credits over $200 USD guarantee at least Build. Claiming has no other effect on the tier, and the included credits are ignored for advancing further.

**Goal: paying for Claude Code.** No plan size helps, because the credits exclude it. In an organization that holds only these credits, an uncovered request such as a Claude Code session produces this message in Claude Code:

```text
Credit balance too low · Add funds: https://platform.claude.com/spending/billing
```